A company that runs several Claude organizations does not file a separate application for each of them. One application stands for the entire company, so the first decision is which organization will submit it, settled ahead of opening the link. That single-application rule governs requests for zero data retention or the beta Enterprise Frontier Safeguards program that start from a software vendor's link to the Verification Portal, the site where Anthropic takes program applications.